A remote MCP server that supports neither Dynamic Client Registration (DCR) nor a Client ID Metadata Document (CIMD) can see sign-in fail for part of its Claude users even though Anthropic holds its client secret. The affected connections, older ones among them, bypass the client that the developer supplied for the directory listing. An organization's client or Anthropic's client serves them when one is present, and DCR or CIMD is the fallback. With none of these available, nothing is left to sign in with. This is one exception to the use of Anthropic-held client credentials entered in the developer portal.